# Review notes: a `claude -p` job upgraded to Claude Code 2.1.354

A pull request bumps a nightly job to Claude Code 2.1.354 (December 21, 2026). The job runs `claude -p` on Google Cloud's Agent Platform in the `us` region. Four comments follow.

**1. Cost: the fast mode entry.** The job passes this through `--settings`:

```json
"fastMode": true
```

It did nothing before, because Opus 5.5 ignored it on Agent Platform. This release added fast mode for Opus 5.6 there, and the entry began running Opus 5.6 fast at double the price in the `global`, `us` and `eu` regions. A `-p` run gives no notice. Remove the entry unless fast mode is intended.

**2. Blocking: thinking in `CLAUDE_CODE_EXTRA_BODY`.** A second step uses `sonnet` and sets thinking to `between_tools` through that variable. The release marked this as breaking: Sonnet 5.6 returns an error when the variable sets thinking to `disabled` or `between_tools`. Either drop the setting or pin Sonnet 5.5, which accepts `between_tools`.

**3. Blocking: the connector upload.** The new step asks Claude to send a report file to a connector. Sending local files, and saving offered files into `connector-downloads` under `~/.claude/projects`, were added for the terminal, VS Code and the desktop app only, with `-p` excluded. In those interactive surfaces Claude asks before the first file to each connector, the connector must support it, and on Team and Enterprise an owner must turn on File transfers.

**4. The `npm` wrapper.** The job installs a plugin from npm through a wrapper script that clears the environment and changes directory. Since this release such plugins need npm 7 or later, and a wrapper has to pass on `NODE_OPTIONS` and stay in the same folder.